**Our GitHub admin wants a scope-by-scope list before issuing a token for my Claude Managed Agents bot. What do I send her?**

Send her the actions your agent performs, matched to these scopes for the Managed Agents beta:

| Action | Scope |
| --- | --- |
| Cloning private repositories | `repo` |
| Creating pull requests | `repo` |
| Reading issues | `repo` (private) or `public_repo` |
| Creating issues | `repo` (private) or `public_repo` |

An agent that only reads or files issues on a public repository can get by with `public_repo`, while opening pull requests calls for `repo`. Ask her for a fine-grained personal access token that carries the minimum required permissions and nothing more. Tokens with broad access to a GitHub account should be avoided.